Because an Admin API key can't gain scopes once it exists, the HTTP methods your integration will use should be settled before you ask for the key. For Claude Enterprise's beta project tag endpoints, which handle cost-reporting labels on claude.ai projects, the mapping follows the method. An integration that sends both `GET` and `POST` requests needs an Enterprise Admin API key created with both scopes: `read:project_tags` for the `GET` calls and `write:project_tags` for the `POST` calls.